**Q: Experienced dev, new to Agent Skills. Which parts of a Skill need built-in checks? I don't want to gate every trivial step.**

Anthropic's checklist targets two cases. Critical operations should have validation or verification steps, and quality-critical tasks should include feedback loops.

The plan-validate-execute pattern is one way to build this in. Claude writes a plan to a structured file such as `changes.json`, a script validates it, and only then are the changes applied. The full workflow is analyze, create the plan file, validate the plan, execute, and verify. Claude can iterate on the plan without touching the originals, and specific error messages help it fix problems.

Use this pattern for batch operations, destructive changes, complex validation rules and high-stakes operations.